A university lab has an agent that surveys research papers, hosted on Claude Managed Agents, with a second model attached to advise it. The graduate student maintaining it changes the agent's model to Claude Fable 5.2 and wonders whether one edit is enough.

It isn't, because the agent has two model names. An advisor on a Claude Managed Agents agent is held to the same model requirements as the advisor tool, which is in beta: the advisor must be at least as capable as the model doing the work. With the agent on Claude Fable 5.2, the only accepted advisors are Claude Fable 5.2 and Claude Mythos 5.2. The student therefore sets the advisor's `model` to `claude-fable-5-2` or `claude-mythos-5-2` when changing the agent's model. If the agent's `model` object sets `speed: "fast"`, that setting has to be removed too.